The owner of a two-person bookkeeping firm wants to tailor a Claude plugin to her business, but she has connected nothing that Claude could search for company details. She wonders what happens in that case. The cowork-plugin-customizer skill in Anthropic's knowledge-work-plugins repository covers it in its reference file search-strategies.md, under the heading "When Knowledge MCPs Are Unavailable." Knowledge MCPs are the connections used for automatic discovery of organizational context.

The instruction reads: "If no knowledge MCPs are configured, skip automatic discovery and proceed directly to AskUserQuestion for all categories." AskUserQuestion puts questions to the user, so the answers come from her instead of from searches. "All categories" covers the tool names (source control, project management, chat, analytics, design and CRM) and the organization values (workspace/project IDs, team conventions, and channel/team names).